**Worked example: reacting to a created, edited or deleted config file in Claude Code**

A team wants Claude Code to run a script whenever `.envrc` changes on disk. The FileChanged hook event fits, and its `matcher` names the file to watch:

```json
{
  "hooks": {
    "FileChanged": [
      {
        "matcher": ".envrc",
        "hooks": [
          { "type": "command", "command": "/path/to/on-envrc.sh" }
        ]
      }
    ]
  }
}
```

A command hook gets its JSON input on stdin. The script pulls out `file_path`, which is always absolute, and `event`, which takes one of three values:

```bash
#!/bin/bash
INPUT=$(cat)
FILE=$(echo "$INPUT" | jq -r .file_path)
case "$(echo "$INPUT" | jq -r .event)" in
  change) echo "modified: $FILE" >&2 ;;
  add)    echo "created: $FILE" >&2 ;;
  unlink) echo "deleted: $FILE" >&2 ;;
esac
```

The `unlink` branch can respond to a deletion, but it cannot prevent one. FileChanged hooks have no decision control, and Claude Code discards a `continue` field in their output.

Suppose `.envrc` refers to two other files that should be watched as well. The script can return their absolute paths in `watchPaths`. Each returned array replaces the dynamic watch list rather than extending it, so a run that returns only one of the two paths drops the other. `.envrc` itself needs no entry, because paths that come from `matcher` are always watched. Since the matcher also filters which hook groups run, the discovered files need a second FileChanged group with its matcher omitted, which matches every watched file.